**I'm new to Zoom bots. If I put a button in a message card, does my app find out when somebody presses it?**

Yes. With the Zoom Chatbot API, a button in a message card sends a webhook when it is clicked, so your app is notified of the press. This behavior is described in the button-actions example of the team-chat skill in the Zoom plugin, a partner-built Claude plugin for planning, building and debugging Zoom integrations, kept in Anthropic's knowledge-work-plugins GitHub repository.

What Zoom sends to your webhook on a click is `interactive_message_actions`. Your webhook handler then decides what to do by looking at the `value` that you assigned to the button when you sent the card.